Delegated work in the Chief of Staff Agent example from Anthropic's claude-cookbooks repository goes to one of two subagents: the Financial Analyst or the Recruiter. Both execute Python scripts, drawn as separate nodes (`Scripts1` for the Financial Analyst, `Scripts2` for the Recruiter). The component graph draws no direct arrow from the main agent to either subagent. Instead, the Chief of Staff connects to its tools, and among them is the one that reaches both subagents, the Task tool, declared as `Tools --> Task[Task Tool]`.